**Q: My guess is that writing tasks were what won over Claude doubters at Jamf. Is that right?**

Yes. Anthropic's case study on Jamf, which rolled out Claude Enterprise to its workforce, names communications drafting as the most common trigger for converting skeptical employees. These employees had worried that Claude would produce generic output. They changed their position after watching a colleague use it to produce a strong first draft, one that could be refined in minutes instead of hours. In that account, the shift came from seeing a coworker's result. Heavy document loads, such as compliance reviews and policy research, were a close second trigger.